**If one group in a Claude Enterprise organization is regulated and its spend requires separate oversight, does the company-wide monthly review cover it?**

Not by itself. A regulated group whose spend needs separate oversight should get a dedicated spend review, with its own owners responsible for it. That review is an addition: it sits on top of whatever cadence the rest of the organization follows, whether that is monthly, biweekly or weekly. The condition matters, because this applies when the group's spend actually calls for separate oversight. Deciding whether any group meets that condition is one of the two judgment calls in Claude Enterprise spend governance, alongside choosing how often the organization reviews spend overall.